Audience members at an Agent Battle ("Claude Plays Minecraft") demo can join the Minecraft server under any username, and they need no Microsoft account to do it. That works because the server does not require Mojang authentication. One line in `server/server.properties` is responsible, and the bot server's README describes it as load-bearing: `online-mode=false`.